# Pull request description: harden the per-customer agent sandbox

**Background.** Our sandbox calls Claude with one customer's OAuth access token from Linked billing, a Claude Platform OAuth feature that is in beta. It holds a TypeScript agent that reads the token from a credentials file, a Python helper that writes the file, and a short Python job that makes its own Anthropic SDK calls. This change touches all three.

## Helper: swap the file instead of overwriting it

The helper opened the credentials file and rewrote it in place, which could expose half a file to the agent. It now creates a temporary `0600` file in the same directory and renames it over the old one. It runs as the agent's user.

```python
handle, temporary_path = tempfile.mkstemp(dir=credentials_dir)  # mode 0600
with os.fdopen(handle, "w") as temporary_file:
    json.dump(body, temporary_file)
os.replace(temporary_path, credentials_dir / f"{profile}.json")
```

Here `body` is the credentials JSON, and `profile` supplies the file name.

## Agent: resend once after a `401`

A refresh retires the earlier access token, and requests using it get a `401` within a few minutes. The TypeScript SDK on its own fails that request and doesn't resend it with the new token. The C# SDK shares this behavior. The agent now sends the failed request once more, and the next request goes out with the new token.

## Job: stop using `ANTHROPIC_AUTH_TOKEN`

The job's SDK client read the token from `ANTHROPIC_AUTH_TOKEN`. Had `ANTHROPIC_API_KEY` been set too, the client would have sent the key instead. The job now gives the token to the client at build time, and such a client sends only the token.